Planning a helpdesk for a pest-control supplier, a C# developer writes one open question on the whiteboard: if Claude declines a customer's question, should the backup logic live in the application, or can the API side take care of it?

Claude Platform has examples for both placements, under the name refusal fallbacks. The client-side approach registers middleware in the application's SDK code and handles fallback state. The server-side approach uses the `fallbacks` parameter.

Both appear among the runnable programs under `examples/` in the Anthropic C# SDK repository, `https://github.com/anthropics/anthropic-sdk-csharp`. He can read the middleware registration and the `fallbacks` parameter in real C# syntax and compare them before choosing. The Python, TypeScript, Java, Go, Ruby and PHP repositories include refusal-fallback examples as well, while the Rust repository does not.